**Q: How does Claude express "press these together" versus "press one after another" in the browser use tool?**

The separator in the `key` member's `text` input tells you. With `browser_toolset_20260801`, there are three forms:

```json
{ "text": "Enter" }
```
A lone name presses a single key.

```json
{ "text": "ctrl+a" }
```
A `+` joins keys into a chord, pressed together.

```json
{ "text": "Backspace Backspace" }
```
Spaces separate the keys of a sequence.

`key` also has an optional `repeat` from 1 to 100, defaulting to 1. Keeping a key or chord down over time is a different member's job: `hold_key` takes `text` plus a `duration` of 0 to 30 seconds. Your application parses these strings and validates the ranges, since the API doesn't enforce them.